A foreground Bash or PowerShell command in Claude Code's main conversation can be sent to the background after a chosen delay. The delay counts only when it is shorter than the command's own timeout, it is measured in milliseconds, and the lowest value is `2000`. The environment variable for it is `CLAUDE_CODE_AUTO_BACKGROUND_TIMEOUT_MS`, which has no value until someone sets one. A `settings.json` entry at the minimum:

```json
{
  "env": {
    "CLAUDE_CODE_AUTO_BACKGROUND_TIMEOUT_MS": "2000"
  }
}
```